Two network details matter when planning a Claude Enterprise IP allowlist (beta), which admits users only from listed IP ranges. First, remote users on mobile data, home Wi-Fi, or a laptop off the VPN stay blocked until they connect through a listed network. Second, Claude in Chrome, Cowork, Remote Tools, and work across apps in the Office add-ins connect through `bridge.claudeusercontent.com`. When your proxy sends that host out through a different address than it uses for `claude.ai` and `api.anthropic.com`, add that address to the list.